The Claude 1 models went through two dated steps on the Claude Platform in 2024. Anthropic announced their deprecation on September 4, 2024. Retirement came separately, on November 6, 2024, when Anthropic retired the Claude 1 models together with the Instant models. The September announcement named Claude 1 only. Both notices pointed developers to the Model deprecations page for details.